In Anthropic's anthropics/healthcare GitHub repository, which holds the Claude for Healthcare plugin, `managed-agents/` is a placeholder directory. It is reserved for `agent.yaml` templates that target the Managed Agents API, whose path is `/v1/agents`. The directory's README closes with the words "Nothing here yet," and no templates have been added to it.